# Decision guide: setting up review and cost tracking for the Migration Kit's gap inventory

Running `prompts/02-gap-inventory.md` from the Claude Code Migration Kit involves a few choices. The gap inventory it builds is a table of code sites where the target language requires an explicit answer.

**What goes in `[name your gap]`?** Pick the thing the target language demands that the original language let developers keep in their heads. For Rust, ownership and lifetimes is the listed example. For TypeScript strict, it is nullability. Interface contracts and error propagation are also named.

**What goes in `[reviewer model]`?** This was already decided in the Model plan signed off at the feasibility gate. The skeptic reviewers, two agents that attack inventory entries in batches by file or struct, run on that model. If they inherit the session default instead, the prompt counts it as a deviation and requires it to be logged.

**Are two reviewers worth it?** The prompt acknowledges that two per batch double the spend. It weighs that against Run 1, recorded in RUN-NOTES, where the skeptic round found seven evidence defects in twenty otherwise-confirmed rows. The reviewers run in parallel in separate contexts, are blind to each other's verdicts, and must each cite the line behind their call.

**Where is the spend recorded?** Claude appends one timestamped line for the step to `migration/cost-log.tsv`, creating it when absent with the header `step\ttimestamp\twall_clock_min\ttokens\tsubagents\tmodel`. The prompt's example of a valid tab-separated row is:

```
3	2026-06-11T14:02Z	21	2035336	35	claude-sonnet-4-6
```

The step number and values vary, but the format doesn't. No `key=` prefixes are used, and a value that isn't available is written as `unknown`.